**I've quoted for years. In quote-build's hours ladder, Fusion's library feeds get treated as weaker than our own cutting data, yes?**

Yes. The quote-build skill in Claude for Manufacturing ranks the basis for machine hours on four rungs: routing, closed-job actuals, geometry-derived hours from the confirmed estimate, and first principles. Library feeds, marked `fusion_default`, count as rung 4 and must be labelled "library defaults, not plant data." The ladder has two other fixed rules. Actuals flagged `probable_standard` never outrank rung 3, the geometry-derived hours. And setup hours and run hours are carried separately at every rung, whichever one supplies the number.